The **Plugins** card in the Claude for Government admin portal is not a list of what members have added for themselves. Member-added plugins are kept apart from the plugins that administrators upload and never appear on that card. Whether members may add their own plugins at all depends on two settings, each turned off unless an administrator changes it: **Let members add plugin marketplaces** and **Let members add their own plugins**.